`future.result()` supplies the content of the final result when a background call succeeds in Anthropic's Python async tool loop example for the Claude Messages API. The `future` is the object that the executor returned for the slow work. The block repeats the `tool_use_id` from the call's earlier running result, the placeholder marked `"status": "running"`, and it leaves out the `status` key.

```python
{
    "type": "tool_result",
    "tool_use_id": tool_use_id,
    "content": future.result(),
}
```